**Can a key without Activity Feed scope read just the hash tiles or proofs for our Access Transparency log?**

No. The whole transparency log surface (beta) in the Compliance API requires the Activity Feed's scope, and you read it with the same key you use for that feed. Hash tiles and proofs are included in the requirement.

The reason is the entry bundle endpoint, `GET /v1/compliance/transparency_log/tile/entries/{index}`. An entry bundle is a run of consecutive log entries, and those entries are event plaintext: the canonical bytes of each Access Transparency event, made of a schema-version byte followed by canonical JSON of fields such as `id`, `actor`, `reason_code`, and `resource_details`. Since the log exposes event content and not only hashes, its endpoints sit behind the scope that governs the feed's events.